To get server-managed settings flowing again in Claude Code after an exported `CLAUDE_CODE_USE_*` provider variable or non-default `ANTHROPIC_BASE_URL` stopped the fetch, the user has two fixes. One is deleting the export from the shell. The other is giving the variable an empty string, `""`, in the `env` block of user settings, which takes effect ahead of the eligibility check. Both depend on the user acting. An organization that can't rely on that should ship its policy to devices through OS policies or a managed settings file, the channel called endpoint-managed settings.